# How to scope a Claude Fable 5.2 migration in a project that mixes Messages API code and managed agents

**Step 1: Get a report first.** The `/claude-api` command lets Claude help migrate code. This version changes nothing and lists what would break:

```text
/claude-api list what breaks moving to claude-fable-5-2. Don’t edit code.
```

**Step 2: Confirm data retention.** Claude Fable 5.2 and Claude Mythos 5.2 are Covered Models with a 30-day retention requirement, like Claude Fable 5.1 and Claude Mythos 5.1. On the Claude API, requests fail when the organization or workspace lacks it. Under legacy zero data retention (Legacy ZDR), the models are unavailable without Anthropic's express authorization; contact your Anthropic account team or configure retention workspace by workspace.

**Step 3: Check for customer-managed encryption keys (CMEK).** If your organization has them, neither 5.2 model offers structured outputs, as with Claude Fable 5.1. Strict tool use and JSON outputs are both affected. Search for `strict: true` and `output_config.format`, remove them, and validate results yourself.

**Step 4: Migrate the Messages API code.**

```text
/claude-api migrate this project to claude-fable-5-2
```

**Step 5: Move agents by their own procedure.** Claude Managed Agents has separate steps for changing an agent's model. When you do it, set any advisor's `model` to `claude-fable-5-2` or `claude-mythos-5-2`, and remove `speed: "fast"` if the agent's `model` object has it.

**Step 6: Plan rollback for conversations in progress.** Sending a Claude Fable 5.2 conversation back to Claude Fable 5.1 drops its reasoning, and no error signals it. Other switches can do the same, so verify which ones preserve reasoning before moving a conversation to or from Claude Fable 5.2 or Claude Mythos 5.2.